**Decision guide: which Rill plugin skill fits a dashboard task**

The Rill plugin in the Claude marketplace, according to its listing, gives an agent deep knowledge of six resource types in the Rill business intelligence platform: models, metrics views, canvas dashboards, explore dashboards, connectors and themes. The stated purpose is to let the agent create and iterate on new Rill projects or change existing ones. Two of the six types are dashboards, and each has a dedicated skill.

**If the dashboard should be interactive and of the explore type,** the skill to rely on is `rill-explore`, which covers interactive explore dashboards.

**If the dashboard should be free-form,** the skill is `rill-canvas`. Canvas dashboards can hold charts, KPIs (key performance indicators) and custom Vega-Lite visualizations. One of the listing's sample prompts targets this type: "Build a canvas dashboard summarizing sales by region".

**If the task is about theming,** `rill-theme` applies.

**If a connector needs configuring,** that work belongs to `rill-connector`.

**If the change concerns settings for the whole project,** `rill-rillyaml` covers project-level settings.

Picking a skill by hand is optional. While a user works on Rill project files, the plugin's skills load automatically. A user who prefers to state the task can invoke the skills directly with a prompt such as the canvas example above.